A newsletter tool saves each Claude response the moment it arrives and then pauses while email previews render. When something broke during one pause, the saved conversation ended with a tool call that had no answer.

With async tools on the Messages API, the application does the waiting: it holds Claude's `wait` call by leaving it unanswered until a slow call finishes or a limit passes. A hold can last minutes. Append a response that contains tool calls to `messages` only after the hold is over and its results are ready. In Python:

```python
late_results = take_finished(limit)  # your hold; returns final results
# build first_results: one tool_result per call in this response, wait included
messages.append({"role": "assistant", "content": response.content})
messages.append({"role": "user", "content": [*first_results, *late_results]})
```

With this order, an error during the hold happens before the response is stored, so no call in `messages` is left unanswered.